A Go developer building a travel assistant has written a `for` loop that sends a message to Claude, looks for tool requests, calls a weather function, appends the result and sends everything back. The loop is growing, and most of it has nothing to do with travel.

The Anthropic Go SDK provides `BetaToolRunner` for this job. It is a beta feature, used through the `toolrunner` package, that handles the tool use conversation loop automatically, and it is recommended over a manual loop. The developer defines tools with `toolrunner.NewBetaToolFromJSONSchema`, passes them to `client.Beta.Messages.NewToolRunner`, and runs the result:

```go
message, err := runner.RunToCompletion(context.Background())
```

A manual loop still has its place when a tool call needs a person's approval first, or for custom logging or conditional execution. A plain weather lookup needs none of those, so the runner can replace the hand-written code.